**Accept edits mode: republishing an artifact without asking**

In Accept edits mode, a Claude Code cloud scheduled task run (research preview) started by its schedule or **Run now** can republish an existing artifact unprompted when all of these hold:

* You can edit it, and it belongs to your own organization.
* You own it, if the publish carries more than the page, such as supporting files.
* It isn't shared publicly.
* If shared with specific people or your organization, viewers don't automatically see each new version.
* The publish doesn't force over a newer version.
* The publish declares no runtime capabilities.
* The existing page holds no grant reaching beyond it, such as connector calls.